A help-desk analyst is asked how a developer can tell, just by looking at the terminal, that the organization's healthcare setup has reached their machine. Claude Code shows three signs in a local session once the HIPAA configuration is applied:

1. At startup it prints `Per your organization's policy, some features are limited · /status for details`.
2. A `HIPAA configured` tag appears at the right of the footer, below the prompt. Before v2.1.286, the tag read `HIPAA`.
3. After entering `/status`, the **Status** tab lists `HIPAA` on the `Organization configuration` line.

These signs confirm local sessions only, not cloud sessions. They also look identical under the earlier (local mode) HIPAA configuration and the unified one, so they can't tell the two apart. For that question, an Owner looks at **Organization settings > Data and privacy**.